**Submitting a server whose users have different URLs**

When an MCP server's users don't share one address, its Claude Connectors Directory listing can't be published until it carries the **Verified** label. The author declares this setup by selecting **Users connect to different URLs**, then picking **URL pattern** or **Multiple URLs**. The same screen accepts either a pasted `https://` URL or a custom connector the author previously added to Claude. All of this happens in the developer portal's Connection step.